**Q: Simple product lookups seem too easy to bother testing. Can we skip them and put our eval effort into edge cases?**

No. Anthropic's guide to the anatomy of effective commerce agents (September 2026) puts simple lookups among the core requests, which make up the bulk of traffic, so a failure there affects most sessions. Core-request evals also include multi-constraint requests, product and plan questions, and multi-intent messages, where one message asks for several things. For the product and plan questions, the guide says to check two things. Every price, availability, and attribute the agent states should trace back to returned data, and the agent should say when data is missing rather than inventing it.